A developer of a podcast transcription tool keeps AWS policies in version control and wants the exact text that lets only chosen Claude workspaces use the company's AWS KMS key. For customer-managed encryption keys (CMEK) on Claude Platform, this statement replaces the `AllowAnthropicCMEKCrypto` statement from setup:

```json
{
  "Sid": "AllowAnthropicCMEKCrypto",
  "Effect": "Allow",
  "Principal": {
    "AWS": "arn:aws:iam::915198916910:role/anthropic-cmek-client-us"
  },
  "Action": ["kms:Encrypt", "kms:Decrypt"],
  "Resource": "*",
  "Condition": {
    "StringEquals": {
      "kms:EncryptionContext:anthropic:org_uuid": ["<ORGANIZATION_UUID>"]
    },
    "StringEqualsIfExists": {
      "kms:EncryptionContext:anthropic:compartment_uuid": ["<COMPARTMENT_UUID>"]
    }
  }
}
```

`<ORGANIZATION_UUID>` becomes the Anthropic organization ID. The compartment array takes the compartment ID, the identifier that names a workspace in the policy, of every workspace that uses the key. Any workspace missing from the array can't use it. If the transcription tool's key already protects data, the policy needs one more statement beyond this one.